Testing an instruction change inside a session that was already underway won't show the new text. For example, an administrator rewrites a Claude Tag Bundle's instructions while a session is running, and that session carries on with the version it began with. The request that made the edit, Update Bundle in the beta Claude Tag API (Claude Enterprise organizations only), has no effect on the instructions of running sessions.